**Advisor-side caching**

Advisor-side caching means caching the prefix of the advisor model in the Claude API's advisor tool (beta), the feature that lets an executor model consult a higher-intelligence model mid-generation. Anthropic's May 13, 2026 article says that on multi-call conversations it pays off after roughly three consults. Anthropic's computer use reference implementation defaults to 5-minute ephemeral caching for this purpose.